An organization can make 1,200 requests per minute to endpoints that retrieve, list or stream, and 300 requests per minute to endpoints that create resources like sessions, environments and agents. Reading thus gets four times the allowance of creating. These two figures are the per-organization rate limits for Claude Managed Agents, and they are kept apart from the limits that govern the Messages API.